Every time retention wobbles, Grace, a growth analyst at an education company, starts from a blank prompt and tries to remember the steps she gave Claude last time. Some weeks she forgets to ask for the segment breakdown.

The `/metrics-review` skill gives her those steps ready-made. It ships in the Product Management plugin for Claude Cowork, and it reviews and analyzes product metrics with trend analysis and actionable insights. It is already structured to do three things: find the anomaly, segment to the driver behind it, and write the story. Grace adds the plugin, points Claude at the folder holding her metrics exports, and runs `/metrics-review`. The skill is a starting point that she can later customize. If her admin manages plugins and this one is not available yet, a written prompt for the same analysis still works without it.